**The last sentence of the Claude Fable 5.1 scope instruction**

Anthropic's scope instruction tells Claude Fable 5.1 to hold back on nearby fixes, unrequested extensions and surplus committed tests when implementing a feature. Its final sentence sets the boundary of those restrictions: they apply to additions beyond the task, and the requested work itself is still to be delivered in full.

```text
This is about extras only: implement every behavior the task asks for, completely.
```